A newly created chat can be traced to its author through one record from Anthropic's Compliance API. Such a record has the `type` `claude_chat_created`, identifies the chat and project with `claude_chat_id` and `claude_project_id`, and includes `id`, `created_at`, `organization_id`, and `organization_uuid`. Its `actor` object, when it is a `user_actor`, supplies `email_address`, `user_id`, `ip_address`, and `user_agent`. Records like this are the entries of the `data` array in an Activity Feed response, which sits beside the top-level fields `has_more`, `first_id`, and `last_id`.